A data engineer named Tomas works in a repository that mixes Python scripts with a Go service. He set up error checking for the Python side in Claude Code and wonders why Claude still misses mistakes in the Go files.

The reason is that each Claude Code code intelligence plugin covers one language. A plugin connects Claude Code to a language server, the separate program that reports diagnostics and looks up symbols, through the Language Server Protocol (LSP). The plugin itself tells Claude Code two things: which command starts that language server, and which file extensions it handles.

Tomas has `pyright-lsp`, which handles Python. For Go he needs the `gopls` binary on his machine and a second plugin, installed at the Claude Code prompt in a terminal session:

```
/plugin install gopls-lsp@claude-plugins-official
```